"Do we have to swap out our cloud login for an Anthropic one?" asked the lead developer of a museum audio-guide builder. The product calls Claude Models on Google Cloud (Google managed), and the team wants each museum identified on its requests.

User profiles, which attribute Claude requests to an end customer, handle this without changing how the app authenticates its model calls. On Claude Models on Google Cloud (Google managed), as on Amazon Bedrock and Microsoft Foundry, the profiles are created in an Anthropic organization on a different platform, usually the Claude API.

The team therefore holds two sets of credentials with separate jobs. The Anthropic organization's credentials serve only to manage user profiles. Every request to Claude continues to use the cloud platform's credentials. Which organizations are allowed to hold profiles is specified per platform, so the team should confirm that for theirs.